Ana's team launches a notifications service next week. It has no traffic history to base thresholds on, so she considers asking Claude to check on it periodically until patterns emerge.

The `ONCALL.md` policy in Anthropic's On-Call Kit rules that out. New services get conservative starter alert rules before launch, "never a monitoring routine." The work is divided in two: Claude proposes the rules by analogy to the closest existing service, and a human installs them. For Ana, that means taking a proposal modeled on whichever current service most resembles the new one and having a teammate put it in place ahead of launch day.

The template gives its reason in one line: "Coarse rules that cannot die silently beat clever monitoring that can." This fits the wider paging policy, under which deterministic alerts page humans directly and Claude is never in the detection path.